Kenji, a DevOps engineer, set up Claude Code on a stripped-down Linux server. The version check works, but the program dies as soon as he starts it, and he suspects the minimal system lacks something the program depends on.

On Linux, `ldd` can show whether the Claude Code binary is missing shared libraries, the system components a program loads in order to run. With `claude` on his PATH, he runs:

```bash
ldd "$(command -v claude)" | grep "not found"
```

Any line printed points to a library that is absent, and he may need to install system packages to supply it.

The distribution matters too. On Alpine Linux and other musl-based distributions, there is a separate problem to check: a mismatch between musl and glibc binaries. If Kenji's server runs Alpine, he should investigate that mismatch as its own issue.